### Should my client send a result for a blocked custom tool call?

No. When Claude Managed Agents has already ruled a custom tool call out, the reply comes from the server. Your Python client leaves the tool unexecuted, does not send a `user.custom_tool_result` for that call, and carries on reading the event stream. The signal for this hands-off handling is found on the `agent.custom_tool_use` event, where `evaluated_permission` is deny rather than allow or ask.